**Q: How can we tell whether we're ahead of or behind our competitors on AI?**

A: Benchmark against industry standards, says Anthropic's Enterprise AI Transformation Guide. It offers three routes for learning where an organization's AI maturity ranks against the rest of its market: partner with industry groups, consult analyst reports, or engage peer networks. The guide mentions two points of comparison, adoption velocity and ROI (return on investment) per use case. It says that knowing the organization is outpacing competitors on either one validates its strategy and identifies areas that need acceleration.